Sam inherited a Python MCP server from a departed teammate. Function parameters have no annotations, a base URL is typed as a lowercase variable inside three different functions, and one model fails because `Field` was never imported.

The Code Quality checklist in the mcp-builder skill's Python MCP guide (Anthropic's anthropics/skills repository) covers each fault. The file must include proper imports, Pydantic imports among them. Type hints must be used throughout the code. Constants must be defined at module level in UPPER_CASE, so the URL moves to a single capitalized name at the top of the file. The guide's key imports give Sam a starting point:

```python
from mcp.server.fastmcp import FastMCP
from pydantic import BaseModel, Field, field_validator, ConfigDict
from typing import Optional, List, Dict, Any
from enum import Enum
import httpx
```